**I figured a 500 means the server rolled everything back, so my pipeline just posts the plugin ZIP again. Anything wrong with that?**

Yes, that assumption doesn't hold for the Claude Enterprise Plugins API. An upload, whether it creates a new plugin or a new version, might have been stored even though you saw a `500`, a `503`, or no response at all. Don't resend it blindly.

Removals have a related quirk. If you repeat a plugin deletion or the removal of an installation setting, and the first attempt went through, the second returns `404`. Count that `404` as success, provided the IDs in the request are the right ones.